Wen builds audio tours for a botanical garden. Claude's answer to a visitor's question is ready quickly, but there is still dead air before the voice begins to speak it.

The Claude Cookbook's ElevenLabs voice assistant notebook shortens that silence by streaming the speech too. It calls `text_to_speech.stream` with the `eleven_turbo_v2_5` model, which yields audio chunks as they are produced. In this Python code, `elevenlabs_client` is an `elevenlabs.ElevenLabs` client, `VOICE_ID` is the chosen voice's ID, and `claude_full_response` is Claude's complete reply text:

```python
audio_buffer = io.BytesIO()
audio_generator = elevenlabs_client.text_to_speech.stream(
    voice_id=VOICE_ID,
    output_format="mp3_44100_128",
    text=claude_full_response,
    model_id="eleven_turbo_v2_5",
)
for chunk in audio_generator:
    audio_buffer.write(chunk)
```

In the notebook's sample run, the first audio chunk arrived after 0.39 seconds. This step streams the audio output, but its input is the finished reply.